**Q: How does tres-export-3rd-party-contacts tell Tezos, Tron, Bitcoin, XRP and Stellar addresses apart?**

It looks at the prefix and, for some networks, the length. TRES's `accountTxsSummary` query returns no network field, so this TRES Finance plugin skill applies a best-effort heuristic to the address format:

- `KT1`: Tezos (contract)
- `tz1`, `tz2` or `tz3`: Tezos
- `T`, 34 characters in base58: Tron
- `bc1`, `1` or `3`, 25–62 characters: Bitcoin
- `r`, 25–35 characters: XRP Ledger
- `G`, 56 characters: Stellar

Tezos has two labels, since contract addresses starting with `KT1` are marked separately. All of these labels are inferences from the format rather than values reported by TRES.